Priya runs IT for a veterinary clinic and built an MCP server, a program that gives Claude tools to call, so the front desk can reschedule appointments by chatting. When a reschedule fails, she opens the tool's code and spots the cause in seconds. She can't understand why the receptionists get no useful explanation from Claude.

The gap is in what each of them can see. When a tool on an MCP server fails, the server sends Claude an error message. Claude can't see the code that the tool runs, so that message is Claude's only clue about what went wrong. Everything Priya learns by reading the code is invisible to Claude unless the message says it.

Her fix belongs in the error messages themselves. For each way the rescheduling tool can fail, she writes a message that states what went wrong and what Claude should do next.